`/cost` in Claude Code gained a per-model and cache-hit breakdown for subscription users in version 2.1.92 (April 4, 2026). That release also brought a cache-related footer hint for Pro users. The hint shows up when a Pro user returns to a session after the prompt cache has expired, and it gives roughly how many tokens the next turn will send uncached.